`Jo.Kim@example.com` matches `jo.kim@example.com`, but neither matches `jokim@example.com` or `jo.kim+shop@example.com`. To get these results, convert only the letters A through Z to lowercase in both addresses, strip nothing, and require the full strings to be identical. Your language's standard case function is the wrong tool, since it may alter letters outside that range. Sign in with Claude (beta) uses this in-code comparison to test a stored address against the `email` claim of the ID token.